Anthropic's Claude Enterprise case study on Zapier, titled "Zapier builds an AI-first remote culture with Claude Enterprise," lists three key results. AI adoption reached 89% across all employees, the highest in the company's history. More than 800 AI agents were deployed internally, a number that exceeded Zapier's employee count. Usage of the Anthropic app grew 10x year over year.